A developer building a market-research assistant has been writing her own scraper, script runner and notes store. She wonders how much of that she can drop now that the product calls Claude through her company's Google Cloud project.

Claude Models on Google Cloud (Anthropic managed), the Anthropic-run Claude API reached through Google Cloud, includes tools matching those jobs. The web search and web fetch tools are available, each with dynamic filtering, and web domain restrictions are supported. The code execution tool and the memory tool line up with her script runner and notes store. Also offered are the bash, text editor, computer use, browser use and tool search tools.

Three related items are in beta on this offering: the advisor tool, the browser and computer use SDK toolsets, and the memory tool helpers. She confirms model support in each tool page's **Availability** section.